**Keeping one result per call in each results message, in Python**

With Claude's async tools on the Messages API, a background call's newer result must replace the older one if Claude has no stored response in between. A dict indexed by `tool_use_id` gives that replacement directly. When it is non-empty, the history ends with a results message, so the code removes that message with `messages.pop()` and rebuilds it:

```python
def add_results(results: list[ToolResultBlockParam]) -> None:
    if last_results:
        messages.pop()
    for result in results:
        last_results[result["tool_use_id"]] = result
    messages.append({"role": "user", "content": list(last_results.values())})


def add_response(content: list[ContentBlock]) -> None:
    if content:
        messages.append({"role": "assistant", "content": content})
        last_results.clear()
```

Storing a non-empty assistant message empties the dict again. Anthropic's Python example names this dict `last_results`.